**Q: My background thread died on a `ValueError` and the agent never heard back about its tool call. How should I structure the worker?**

A custom tool call in Claude Managed Agents (beta, header `managed-agents-2026-04-01`) stays open until it has a result, so a worker that crashes before sending one leaves the call waiting. Catch the exception, turn it into an error result, and place the send after the `try` block so that every outcome reaches it. In this Python example, `run_deploy` is your own code and `call_id` is the `id` of the `agent.custom_tool_use` event:

```python
def deploy(call_id: str, tool_input: dict[str, object]) -> None:
    try:
        text, is_error = run_deploy(tool_input), False
    except Exception as error:
        text, is_error = f"Deploy failed: {error}", True
    client.beta.sessions.events.send(
        session_id,
        events=[
            {
                "type": "user.custom_tool_result",
                "custom_tool_use_id": call_id,
                "content": [{"type": "text", "text": text}],
                "is_error": is_error,
            },
        ],
    )
```